After a promotion round at an insurance company, Hannah in IT has to change who oversees the claims line. Two team leads step up and one steps away, and she wants to confirm the final list afterwards.

The Zoom Contact Center API treats the overseers as queue supervisors and gives them three operations, according to the Contact Center reference in the Zoom plugin of anthropics/knowledge-work-plugins:

```
GET    /contact_center/queues/{queueId}/supervisors           getQueueSupervisors
POST   /contact_center/queues/{queueId}/supervisors           assignQueueSupervisors
DELETE /contact_center/queues/{queueId}/supervisors/{userId}  deleteQueueSupervisor
```

Hannah assigns the two new leads with the POST call. She unassigns the outgoing lead with the DELETE call, which names that one person through `{userId}`. A GET on the supervisors path then lists who is assigned. Each path is relative to the base URL `https://api.zoom.us/v2`.